Noor is iterating on button layouts dozens of times a day and would like to preview her chat widget without opening a tunnel to the internet for each session.

For an MCP App, the interactive UI served by a Model Context Protocol server, the `modelcontextprotocol/ext-apps` repository includes a test host for development called basic-host. A host is the application that renders the app's UI. Noor clones the repository and installs the dependencies on macOS or Linux:

```bash
git clone https://github.com/modelcontextprotocol/ext-apps.git
cd ext-apps/examples/basic-host
npm install
```

In Windows PowerShell, the directory change is `cd ext-apps\examples\basic-host`. Running `npm start` from that directory starts the test interface, which she opens at `http://localhost:8080`. To connect basic-host to a specific server, such as the one she is developing, she passes its URL in the `SERVERS` environment variable.